**Which Claude Code version first supported Skills?**

Version 2.0.20. Released on October 16, 2025, it added support for Claude Skills, and that was the only item in its release notes. It landed one day after versions 2.0.17 and 2.0.19 (both October 15, 2025) and a week after 2.0.12 (October 9, 2025), which released the plugin system. If you are working on an old installation and want to know whether it predates Skills support, check the installed version:

```
claude --version
```

A number lower than 2.0.20 means the installation is older than the release that introduced Claude Skills.